An Owner who wants most repositories reviewed at Standard but one repository reviewed at Deep can configure that in Code Review. The Owner picks one setting for the organization from Quick, Standard or Deep, and then assigns specific repositories their own. Standard is the default. These settings are called review levels, and the Claude Code 2.1.304 release notes (October 19, 2026) announced them.